**What lasts, what expires and what must never be deleted in EFS customer-owned storage**

Customer-owned storage belongs to the Enterprise Frontier Safeguards (EFS) beta. An organization creates a bucket in its own cloud account, for example in Amazon S3, connects it in the Claude Console, and confirms that a workspace's Sealed Safety Data arrives there. The parts of this arrangement have very different lifespans.

**Permanent: the tie to one organization.** First use binds the bucket, its name, its key and its roles to a single Anthropic organization. In the Claude Console, that happens on saving a workspace with the bucket selected, or on creating a workspace with it. Through the Admin API, it happens with the first successful attach request. Plan as though none of the four can serve another Anthropic organization's customer-owned storage.

**Yours to protect: the cloud resources.** Deleting the bucket, the key or the roles makes the bucket stop working. Ask the team that manages the account about automation, since cleanup jobs exist in some test accounts. Anthropic's recommended home is a dedicated account with no other buckets and no history of customer-owned storage for a different Anthropic organization, although an account with other buckets also works.

**Short-lived: the access token.** Admin API requests for Amazon S3 storage authenticate with an `org:admin` access token from an account that has the admin role. A cURL request carries it alongside two fixed headers:

```text
authorization: Bearer $ANTHROPIC_AUTH_TOKEN
anthropic-version: 2026-10-21
anthropic-beta: efs-2026-10-01
```

When a request comes back with a 401 error, get a new token and send the request with it.